The exit ticket is the final phase of the Lesson Sequence in science lessons built by `k12-lesson-plan-creation`, an agent skill in Anthropic's GitHub repository anthropics/k12-teacher-skills. The Lesson Sequence is the part of a lesson plan that lists its phases. The skill's science reference file, `references/science.md`, sets this position and says how the ticket gets there. It is pulled in under its own phase header with this reference:

```
from_shared:exit_ticket
```